**Sent a client the link to my Claude Design prototype. They can't open it. We're on a Team plan. Bug?**

Probably not. On Team and Enterprise plans, whether a Claude Design design can be shared outside your organization is decided by an owner of that organization. If outside sharing isn't allowed, it is the owner's call and not something you control. Invited people also need a Claude account, which is worth checking with your client.

The workaround is Export, which produces a file you can send in place of the link. For a client review, you might export the whole prototype as one HTML web page from Share > Export, or put every artboard (each screen of the design) into a single PDF.